**Monorepo with AGENTS.md files at several levels, no CLAUDE.md anywhere. Which ones does Claude Code load, and when?**

Loading happens in two stages on Claude Code v2.1.277 or later, assuming no `CLAUDE.md`, `.claude/CLAUDE.md`, or `CLAUDE.local.md` sits in your working directory or above it.

At session start, Claude reads every `AGENTS.md` and `.claude/AGENTS.md` found in the working directory and in the directories above it.

Files below the working directory arrive later. A subdirectory's `AGENTS.md` is read when Claude opens a file in that subdirectory with the Read tool, and only if the subdirectory has none of those three `CLAUDE.md` files of its own. A package folder that carries its own `CLAUDE.md` won't have its `AGENTS.md` read under the default setting.